**I just want to try an OAuth-protected MCP server with the Claude Messages API. Is there a quick way to get a test token without writing the login flow?**

The MCP inspector can guide you to a test token for the MCP connector (beta). With Node.js installed, start it:

```bash
npx @modelcontextprotocol/inspector
```

1. In the left sidebar, set **Transport type** to **SSE** or **Streamable HTTP**.
2. Enter the MCP server's URL.
3. On the right, after **Need to configure authentication?**, click **Open Auth Settings**.
4. Click **Quick OAuth Flow** and authorize on the OAuth screen.
5. Follow **OAuth Flow Progress**, clicking **Continue** until **Authentication complete** appears.
6. Copy the `access_token` value.

Paste that value into the `authorization_token` field of the server's definition in your request's `mcp_servers` array.